**`search_result_index`**

`search_result_index` is an integer in a `search_result_location` citation that says which search result was cited. It is 0-based and counts all `search_result` blocks in the Claude Messages API request, in order of appearance, across all messages and tool results. A `search_result` block is a piece of your own content labeled with a source and title. If a user message holds an API reference result followed by a quickstart result, and they are the only two in the request, their indices are 0 and 1.